For making PowerPoints, PDFs and docs, Claude agents in Notion come with skills already loaded. These are the skills for Claude that are publicly available, and Notion chose to preload them for its agents. Eric Liu, a product manager at Notion, described the setup in a Q&A with Anthropic about how the company ships agents on Claude Managed Agents, Anthropic's APIs for building and deploying agents at scale.